# Should you set `--defer-shutdown-max-min` on your self-hosted runners?

Claude Code self-hosted environments are in public beta on Team and Enterprise plans. Their runners either drain (shut sessions down gracefully) on the first stop signal or, with `--defer-shutdown-max-min <n>` on Claude Code v2.1.238 or later, delay that drain. Three questions settle the choice.

**Do you want sessions to stay where they are during a restart?** If so, deferral fits. After the first `SIGTERM` or `SIGINT`, a deferring runner accepts nothing new but carries on with its current sessions. Because it keeps polling, the control plane leaves those sessions on it instead of requeuing them.

**Can your host wait long enough?** The stop timeout (`terminationGracePeriodSeconds` on Kubernetes, `stop_grace_period` in Docker Compose) must be no shorter than the `n` minutes, the post-release grace that follows them, and the drain added together. At defaults the grace is 75 seconds and the drain takes up to 80, which makes `n` minutes plus 155 seconds. The runner reports the figure when it starts, following the words `Size the stop timeout to at least`. When that much time isn't available, leave the flag unset so the drain begins on the first signal. Otherwise the timeout can expire while sessions are still on the runner, and those sessions never get their `post-session` hook.

**What should happen to idle sessions during the wait?** With the deferral flag alone, idle sessions remain on the runner throughout the `n` minutes. Add `--release-idle-session-min` and the runner lets go of any session whose user has been inactive that long, unless you hold that session. In both cases the runner serves sessions normally in this window, and the limits set by `--startup-timeout-min` and `--kill-session-after-min` stay in force.